The `ai-readiness` skill in Anthropic's anthropics/financial-services repository has Claude describe each AI leverage point it finds at a portfolio company in one line. That line records what the opportunity replaces, how many FTE-hours (full-time-equivalent staff hours) per week it saves, and whether it can be bought off the shelf or needs a light build. For the hours saved, the skill says to assume 30-50%, not 100%.